A data engineer's sync job reads the first batch of Claude project labels without trouble, then fails with `400` on the second. His first request filters for labels starting with "acme", while the follow-up sends only the cursor.

List Project Tag Values in the Claude Admin API paginates with a cursor. He takes `next_page` from the previous response and passes it as the `page` query parameter, which has a maximum length of 48000. The follow-up must also carry the same `include_archived` and `prefix` as the request that produced the cursor; any mismatch returns `400`. The corrected request, with `$NEXT_PAGE` holding the cursor, is:

```
GET /v1/organizations/apps/project_tag_keys/{project_tag_key_id}/values?prefix=acme&page=$NEXT_PAGE
```

He stops once `next_page` is `null`. This endpoint is part of the Admin API for project tags, in beta for eligible Claude Enterprise organizations.